**Worked example: onboarding a Cardputer from a Windows 10 machine without `git`**

Suppose a user has a Cardputer-Adv from claude.com/cwc-makers, has plugged it into a Windows 10 laptop over USB-C, and has installed the cwc-makers plugin from the anthropics/claude-plugins-official repository. That matches the setup assumed by the plugin's `/maker-setup` slash command (`commands/maker-setup.md`), whose purpose is to fetch the build-with-claude repo, flash firmware and install the Claude Buddy apps on a Code-with-Claude Makers Cardputer. The user types `/maker-setup`.

Claude first needs the code from moremas/build-with-claude, and this laptop has no `git`. The command's instruction for that case is to leave `git` uninstalled and download GitHub's archive of the repository, since Windows 10+ ships with `curl` and `tar`, as macOS and Linux do. On Windows the command supplies this PowerShell line:

```
curl.exe -L -o bwc.zip https://github.com/moremas/build-with-claude/archive/refs/heads/main.zip; tar -xf bwc.zip; Rename-Item build-with-claude-main build-with-claude
```

It has three parts separated by semicolons. `curl.exe` saves the zip of the `main` branch as `bwc.zip`, `tar -xf` extracts it, and `Rename-Item` changes `build-with-claude-main` to `build-with-claude`.

With the folder in place, Claude moves on to the plugin's `m5-onboard` skill, which handles provisioning of the device. Once onboarding has finished, the command gives Claude two closing tasks: tell the user how to launch Claude Buddy, and ask what they want to build next. For iterating on apps from that point, the command refers Claude to the plugin's `cardputer-buddy` skill.